**Troubleshooting: seeing Claude requests and answers in a LlamaIndex notebook**

These entries apply to the Python notebook in the Claude Cookbook tutorial "Multi-document agents", published March 2, 2024. It uses LlamaIndex with Claude Opus 5.5 (`claude-opus-5-5`) and builds one ReAct agent, an agent that alternates reasoning with tool calls, for each city document. The name `query_engine` below refers to the notebook's query engine over those agents.

*You want to confirm where the queries are sent.* Compare your logging setup with the notebook's, which sets the root logger and a stdout handler to INFO:

```python
import logging
import sys

logger = logging.getLogger()
logger.setLevel(logging.INFO)
logger.handlers = []
handler = logging.StreamHandler(sys.stdout)
handler.setLevel(logging.INFO)
logger.addHandler(handler)
```

With this configuration, LlamaIndex's calls to Claude are printed as `HTTP Request: POST https://api.anthropic.com/v1/messages "HTTP/1.1 200 OK"`. The path identifies Anthropic's `/v1/messages` endpoint as the destination. A single query in the recorded output produces several of these lines.

*You need only the final answer, without the Thought, Action and Observation trace.* Read the `.response` attribute of the object that `query_engine.query(...)` returns. The notebook displays it at a larger size:

```python
from IPython.display import HTML, display

response = query_engine.query("Summarize about the sports teams in Boston")
display(HTML(f'<p style="font-size:20px">{response.response}</p>'))
```

*`HTML` or `display` is undefined.* The notebook imports both names from `IPython.display`, so run that import line before the rendering cell.

*Async queries conflict with the notebook's event loop.* Jupyter already runs an event loop, and nested loops are normally not allowed. The notebook permits them with the lines below, which are necessary only in a Jupyter notebook:

```python
import nest_asyncio
nest_asyncio.apply()
```